An event-catering platform grew by acquisition and now calls the Claude API from Ruby, Java, C#, PHP and Go. The platform lead wants one review checklist for error handling across all five services.

Four of them can share a pattern. The Anthropic Ruby, Java, C# and PHP SDKs use the same catch order: the not-found class, then the rate-limit class, then a base class as the fallback.

- Ruby: `Anthropic::Errors::NotFoundError`, `Anthropic::Errors::RateLimitError`, `Anthropic::Errors::APIStatusError`
- Java: `NotFoundException`, `RateLimitException`, `AnthropicServiceException`
- C#: `AnthropicNotFoundException`, `AnthropicRateLimitException`, `AnthropicApiException`
- PHP: `NotFoundException`, `RateLimitException`, `APIStatusException`

The Go service needs its own checklist entry, because the Go and Rust SDKs do not use this chain shape. Go returns a single `*anthropic.Error` for all non-2xx responses, which code unwraps with `errors.As` before branching on `StatusCode`.